Hundreds of functions back an airline crew-scheduling assistant, and its developer wants Claude to find the right ones on demand. He sees two similar type strings and starts writing a ticket titled "migrate to the newer one."

There is no newer one. The tool search tool, a server tool on the Claude API with no beta header, has two types: `tool_search_tool_regex_20251119` and `tool_search_tool_bm25_20251119`. They are variants, two search algorithms released together, and neither supersedes the other. The matching `20251119` dates reflect that. His decision is between algorithms, and no migration is due.

A second choice concerns dates. The `type` also accepts the undated aliases `tool_search_tool_regex` and `tool_search_tool_bm25`, which resolve to the latest dated version. The dated string names one version exactly, while the alias follows whichever dated version is latest.